The legacy `usage_report` and `cost_report` endpoints of Claude Platform are curl-only. Together they make up the legacy Usage & Cost Reports, part of organization management, and the Claude Platform SDKs do not include them. A developer whose other Claude API calls go through an SDK still has to switch to curl for these two endpoints.